**Q: I'm new to writing MCP servers. Is there a way to get one of my tool's arguments copied into an HTTP header so my proxy can see it?**

Yes. The Model Context Protocol proposal SEP-2243 (created 2026-02-04, status Final) defines an extension property called `x-mcp-header` for the Streamable HTTP transport. A server MAY add it to a parameter's schema inside the tool's `inputSchema`, the schema that describes the tool's arguments. Doing so designates that parameter to be mirrored into an HTTP header:

```json
"region": {
  "type": "string",
  "description": "The region to execute the query in",
  "x-mcp-header": "Region"
}
```

You choose which parameters to mark, and you can mark none. As a Final proposal, SEP-2243 is a historical record, and the current MCP specification holds the authoritative requirements.